An SDK maintainer wants callers of Anthropic's Rust client library to see an extra detail about a failure. One option is to expose it only in the catch-all case; another is to divide an existing error kind into two narrower ones.

The CLAUDE.md of anthropics/anthropic-sdk-rust forbids both. In the `anthropic` crate, a value, variant or error code that gains a name silently stops matching `Unknown` or `Other`. Code that reads information through that arm would stop seeing it with no warning, so nothing may be readable only through that arm. An existing kind or variant is also never split.

The permitted route is additive. New information about an error is a new method, or a new field of its variant, so she picks one of those two.